**The @ menu for MCP resources in Claude Code**

Typing @ in Claude Code lets a person pick an MCP resource, which is data such as a document offered by a connected MCP server. Once the resource is picked, Claude Code adds its contents to the message. A staff member could type @, choose an event agenda, and write "Book a room for each session," and Claude would receive the session times along with the request. The attached contents reflect the data as it was when the message was sent.